**`tags.claude_apps` is null across the whole response. Checklist?**

`tags.claude_apps` carries chat and session tag values in Usage and Cost Analytics API reports by project and project tag (beta, header `analytics-usage-cost-2026-08-24`). When no row has a value, verify three things:

1. The request groups by `tags.claude_apps[<key>]`, where `<key>` is your tag key.
2. Your code reads the value from `claude_apps`, using the tag key spelled as it's stored.
3. The tag is allowed on chats and sessions.

These checks are for the case where every row is empty. If only some rows have no value, that is expected, even for a required tag.